**Who approves when a coding agent syncs Managed Agents files**

A coding agent working for a user cannot count on an interactive prompt: lacking a terminal, the Anthropic CLI shows what it would do and quits. The approval belongs to the user, so the agent shows the `--dry-run` plan and waits for a go-ahead. The plan deserves a full read, since resources already recorded in the lock file `claude-lock.json` are part of it even when they were not named. If it touches anything the agent did not write, the agent stops and asks. Once the user agrees, `ant apply --yes` carries it out.